An important instruction placed halfway through a long document may go unnoticed by an AI model. To check whether this happens, a user can paste together several paragraphs of reference material, hide one specific instruction midway, and pose a question that can only be answered correctly by catching it. Repeating the question with the instruction relocated to the very top gives a second answer to compare. Claude Academy's AI Capabilities and Limitations course calls this probe "Lost in the middle."